**"It might need the internet someday"**

A coworking space asks a contractor for a do-anything helper that staff can hand whatever chore turns up. The contractor is tempted to allow online lookups just in case. On Claude Managed Agents, that is the situation in which the two web tools, `web_fetch` and `web_search`, stay off. Their `enabled` flag should be true only when the job, as described, needs the web, and a general-purpose or open-ended job does not qualify.

In the Python SDK, the toolset entry in the agent's `tools` list looks like this:

```python
{
    "type": "agent_toolset_20260401",
    "default_config": {"enabled": True, "permission_policy": {"type": "auto"}},
    "configs": [
        {"name": "web_fetch", "enabled": False},
        {"name": "web_search", "enabled": False},
    ],
}
```

The contractor should tell the client how to switch the tools on: set `"enabled": True` on the relevant entry. That change fits once a described job depends on the web, such as checking neighbouring spaces' published prices.